# Prompt Review: Synthesizing Customer Feedback in Claude Cowork

A product manager submitted this prompt for a Claude Cowork task that should yield a brief for roadmap review:

```
Go through this folder and tell me the themes in the feedback, with quotes.
```

**Comment 1: no limit on themes.** Give Claude a number range. "5 to 7 themes" forces real clustering instead of a forty-row tag list. The brief then fits on one page, and the roadmap conversation stays on the top signals.

**Comment 2: no ranking criteria.** Ask for frequency and severity together. Naming both tells Claude how to rank, so the themes come back ordered by what matters to planning rather than only by how often they came up.

**Comment 3: "with quotes" invites a wall of evidence.** Request the single best verbatim, meaning the customer's own words, for each theme. One strong quote does more in roadmap review, and Claude picks the strongest line and links the rest underneath.

**Comment 4: nothing is compared with the plan.** Have Claude flag which themes map to a Linear roadmap item and which are net-new. The brief then arrives split into what validates the plan and what the plan missed.

**Revised prompt:**

```
Read this folder plus the #product-feedback Slack channel and the open Zendesk tickets tagged feedback. Cluster everything into 5 to 7 themes, count how often each shows up and how severe it is, pull the best verbatim for each, flag which map to a Linear roadmap item versus net-new, and write a one-page Voice of Customer brief for roadmap review.
```